**Decision guide: when to use policy-monitor, and how**

This guide covers the policy-monitor skill in the `privacy-legal` plugin of Anthropic's claude-for-legal repository on GitHub.

**Is this the right skill?** Use it if the request sounds like "does our policy cover this", "we want to start doing X — does the policy need updating", "run the policy monitor" or "policy sweep". It also fits any attempt to locate where the privacy policy and the team's real conduct have parted.

**Has the team's practice changed recently?** The skill's premise is that practice advances while the policy lags, never the reverse. Its examples of such changes are a privacy impact assessment that approves a new data category, a data processing agreement signed with a subprocessor that appears on no list, and a triage result that makes a new use case conditional on a disclosure still absent from the policy. A sweep of saved outputs is designed to surface cases like these. If the change is still a proposal, describe it in a direct query.

**Is the outputs folder configured?** Look at the `## Outputs` section of `~/.claude/plugins/config/claude-for-legal/privacy-legal/CLAUDE.md`.

- If it contains `[PLACEHOLDER]`, the crawl sweep is not yet enabled. The skill has Claude say so, offer to diff a described plan against the current policy, and point to `/privacy-legal:cold-start-interview`, where the folder path is supplied.
- If it is filled in, the sweep has the folder path, policy location and last sweep date that it needs.

**Should it run on a schedule?** The intended cadence is weekly, but the plugin ships without the scheduled-tasks integration that scheduled execution requires. Users are told to create their own recurring reminder, in a calendar, task manager or CI, to run `/privacy-legal:policy-monitor`.